`page` and `next_page` implement page-token pagination in Anthropic's Compliance API. A response supplies `next_page`, the client sends it as `page`, and `has_more` indicates when to stop. Endpoints using this scheme include organizations, projects, project attachments, users, roles, role permissions, groups, and group members, each with an endpoint-specific sort order. Files are outside pagination altogether and are retrieved individually by ID.